A toy maker's quality lead photographs each bag's contents and needs the number of marbles to be right. So far he has asked Claude on Amazon Bedrock, "How many marbles are in this image?" and recounted by hand to be safe.

Claude's vision capabilities work better with a counting method spelled out. The Claude Academy course "Claude with Amazon Bedrock" uses two passes, identification followed by verification:

```
Analyze this image of marbles and determine the exact count using this methodology:
1. Begin by identifying each unique marble one at a time. Assign each a number as you identify it.
2. Verify your result by counting with a different method. Start from the bottom-left corner and work row by row, from left to right.
What is the exact, verified number of marbles in this image?
```

In the course's example, this prompt produced the correct count of 12. He sends it as the text part beside the photo's image part.